**A Bedrock computer use request fails with 400 after a model upgrade**

If computer use worked on Amazon Bedrock with Claude Opus 5.5 and starts returning 400 once the model is Claude Opus 5.6, look at which tool the request declares. The newer model doesn't take `computer_20251124`, even though its predecessor did on that platform. Fixing the error takes two steps: revise the agent loop, and move from the old tool to the `computer_toolset_20260801` toolset.